After its first full download of Claude Enterprise cloud sessions, a ski resort's data team wants each later run to pick up only sessions where something happened. Their draft requests one page and quits.

The Compliance API remote session list, open to Claude Enterprise organizations, can be polled by activity time. This cURL call needs a Compliance Access Key with the `read:compliance_user_data` scope:

```bash
curl --fail-with-body -sS -G \
  "https://api.anthropic.com/v1/compliance/apps/sessions/remote" \
  -H "x-api-key: $ANTHROPIC_COMPLIANCE_ACCESS_KEY" \
  -H "anthropic-version: 2026-10-21" \
  --data-urlencode "order_by=updated_at" \
  --data-urlencode "updated_at.gte=2026-12-03T08:00:00Z" \
  --data-urlencode "limit=500"
```

One page is not a finished run. The team passes each response's `next_page` value back as `page`, keeps every other parameter identical, and stops only when `next_page` is `null`. The list follows new activity as it pages and ends once it reaches the present. The timestamp is an example; on the first page it must fall within the last 30 days.